A developer making a museum audio-guide app wants a workspace to use the museum's own encryption key. His Anthropic Terraform provider block uses Claude Models on Google Cloud (Anthropic managed). He copied a colleague's Claude API steps, which end by setting `external_key_id` on an `anthropic_workspace`, and expected to finish wholly in Terraform.

On his platform the work is split between Terraform and the Claude Console. He first grants Anthropic access to the key, which must happen before any attachment. Next he applies the `anthropic_external_key` resource. Then he opens the Claude Console, verifies the key there and attaches it to the workspace there.

The steps differ from his colleague's because the platform in the provider block determines how a key is attached. Once attached, the key can't be detached or replaced.